To confirm that a variance has been fully explained by price and volume, an analyst can test whether Volume Effect + Price Effect = Total Variance, where Total Variance = Actual - Budget (or Prior). The equality carries a condition: mix must be embedded in the price and volume terms. Mix itself is either the residual, also called the interaction term, or is allocated proportionally. This check comes from the price/volume decomposition in the variance-analysis skill, which Anthropic ships in its finance plugin.